Aisha is reviewing a pull request for the screen that closes when a language-exchange call ends, and the team plans to ship an update soon after. She wants a short list of what to look for on the way out of a meeting and on the way to release.

The Meeting SDK React Native preflight runbook in the Zoom plugin for Claude treats these together as cleanup and upgrade posture. The app should leave the meeting and release SDK resources cleanly. Listeners and subscriptions should be removed during component or app teardown. Before release updates, the team should re-check the quarterly version enforcement windows.

Aisha reads the pull request for the leave-and-release code, confirms that each listener and subscription added has a matching removal at teardown, and puts the enforcement-window check on the release checklist.